The rename fails because the database is in use, even though the servers are stopped. A database administrator at a bike-sharing company hits this while restoring self-hosted Claude Managed Agents on Kubernetes, and a connection pooler turns out to be holding connections open.

The swap itself is two statements, run as a database administrator while connected to the `postgres` database:

```sql
ALTER DATABASE <database> RENAME TO <database>_upgraded;
ALTER DATABASE <database>_restored RENAME TO <database>;
```

Here `<database>` is the name from the server's connection string, and `<database>_restored` is the copy loaded from the backup. When either database is in use, look in `pg_stat_activity`, close the connections it lists, and then run again whichever statement failed. Stop the dispatcher, sandbox pods and servers before either rename.